**`onUserHostChanged`, `onUserManagerChanged` and `onUserNameChanged`**

These three `BotDelegate` callbacks track role and name changes in the Zoom plugin's Linux Video SDK example. `onUserHostChanged(IZoomVideoSDKUserHelper*, IZoomVideoSDKUser*)` prints the new host's name. `onUserManagerChanged(IZoomVideoSDKUser*)` prints the user's name together with the result of `isManager()`. `onUserNameChanged(IZoomVideoSDKUser*)` prints the new name. Each one null-checks the user pointer before reading from it.

```cpp
void BotDelegate::onUserManagerChanged(IZoomVideoSDKUser* pUser) {
    if (pUser) {
        printf("[EVENT] Manager changed: %s (Is Manager: %s)\n",
              pUser->getUserName(),
              pUser->isManager() ? "Yes" : "No");
    }
}
```